**Q: If I want audio in my Zoom Video SDK session on Windows, I should turn on audio connection in the join options so it all starts together, right?**

A: That isn't the recommended pattern. The best practice in the Zoom plugin's video-sdk/windows skill is to join with audio disconnected and muted, then connect it in the `onSessionJoin()` callback through the audio helper:

```cpp
// During join
session_context.audioOption.connect = false;
session_context.audioOption.mute = true;

// In onSessionJoin() callback
void onSessionJoin() override {
    IZoomVideoSDKAudioHelper* audioHelper = video_sdk_obj->getAudioHelper();
    if (audioHelper) {
        audioHelper->startAudio();
    }
}
```

According to the skill, all official Zoom samples use this approach. It separates session join from audio initialization, which gives better reliability and error handling.